**Claude Cowork: the permissions model**

Claude Cowork has a permissions model that users can adjust in two places: for each individual chat, or in their settings. One of its modes is called "Act without asking". According to Anthropic's Claude Cowork product guide, even in that mode Claude Cowork asks for confirmation before sensitive actions like downloads, deletions, and sharing changes.